**Ending the copy-paste loop between browser and terminal**

A front-end developer builds a checkout page with Claude Code, opens it in Chrome, copies red error messages from the console, and pastes them back into his terminal. He also compares the page with the designer's Figma mock by eye.

Pairing Claude Code with the Claude in Chrome extension, available on paid Claude plans, gives him a build-test-verify workflow:

1. Build with Claude Code in the terminal, then deploy to a URL that Claude can reach.
2. Test and verify the result in the browser with the extension.
3. Debug with console logs. Claude reads errors, network requests, and DOM state directly, so the pasting stops.

The integration is especially useful for design verification, such as comparing Figma mocks to built output, and for live debugging and automated testing. Letting Claude act on websites is still risky, so he should first review "Use Claude in Chrome safely."